Victor, a QA engineer, bundled a review skill and an automatic script in one Claude Code plugin. He expected the script to stay idle until someone ran `/my-plugin:review`. Teammates report that it runs during ordinary work when nobody has touched that skill.

That behavior is by design. The script is a plugin hook, an action run automatically at a lifecycle event. Plugin hooks don't wait for one of the plugin's skills or commands to be used. Claude Code registers them when a session loads the plugin, and from then on they fire on their events.

The way to limit a hook is to narrow its `matcher` in `hooks/hooks.json`. This one runs only after `Write`, not after `Edit`:

```json
{
  "hooks": {
    "PostToolUse": [
      {
        "matcher": "Write",
        "hooks": [
          {
            "type": "command",
            "command": "\"${CLAUDE_PLUGIN_ROOT}/scripts/format.sh\""
          }
        ]
      }
    ]
  }
}
```

Victor runs `/reload-plugins` to load the change.